**If I'm driving a Claude Code session on my laptop from my phone, which permission modes can I switch between?**

For a Remote Control session, meaning a Claude Code session that runs on your local machine and that you steer from claude.ai/code or the Claude mobile app, four modes are offered when you started the session yourself: Manual, Accept edits, Plan, and Auto.

Two limits apply. Bypass permissions can't be selected from the app. Auto works only if the session meets the auto mode availability requirements.

On mobile, tap **+** in the prompt box and then the **Permission** row, opening **More** first if needed. This list differs from cloud sessions, which offer Accept edits, Plan, and Auto but not Manual.